The circuit breaker in Inference hooks, a Claude Enterprise feature, runs recovery checks after it trips, and those checks send your AI security server a prompt and nothing else. If the server leaves that prompt unanswered, the breaker remains tripped until you turn **Enforce verdicts** back on. **Test connection** likewise sends only a test prompt. A server built purely for the beta file checks must therefore be able to return a verdict for prompts as well.